**Reviewing a pull request that moves our Claude tool runner code to Anthropic's async Python client. The tools still have `@beta_tool` over a plain `def`. Should I approve?**

Ask for two edits per tool first. With the async client in Anthropic's Python SDK, the decorator should change from `@beta_tool` to `@beta_async_tool`, and the function should be declared with `async def`:

```python
@beta_async_tool
async def calculate_sum(a: int, b: int) -> str:
    """Add two numbers together.

    Args:
        a: First number
        b: Second number
    """
    return str(a + b)
```

These decorators define tools for the tool runner, the beta SDK feature that runs a tool when Claude calls it. Check that both changes appear together on every tool function that the async code uses. A number such as this sum still has to be returned as a string.